**Q: Does Claude's GitHub integration need access to every repo I own? And what about my company's repo, where I'm not an org admin?**

It doesn't need all of them. The Claude GitHub App installation page on GitHub lets you choose between allowing Claude access to all of your repositories and allowing it only for specific ones.

Your company's repository follows a different route. When a repository belongs to a GitHub organization that you don't administer, you request access on that same page. GitHub then sends the organization's administrators an email notification about it. After access has been granted, return to Claude and pick the repository again to add its content.